An install of the MCP tunnel stack in Claude Enterprise loses its connection when the token it uses is revoked. For example, if a tunnel has two installs and only one has moved to the new credential, revoking now would disconnect the other. This is why the previous connect token is kept active until each install runs on its replacement.